**Q: My Zoom bot's custom microphone is registered and the meeting join works, but participants hear total silence. I'm on the Windows Meeting SDK and sending my audio in pieces. What size should those pieces be?**

Use 640 bytes per piece. The Zoom plugin's send-raw-data guide says that silent audio from a virtual microphone in the Zoom Meeting SDK for Windows comes from a wrong chunk size, meaning the number of bytes of audio sent at a time, and its fix is to send 640-byte chunks. The guide treats silence and glitches as separate problems: it ties silence to chunk size, whereas it ties glitchy audio to a wrong sample rate, fixed by using 48000 Hz.